# Pre-release checklist for clients that send `tool_definition` blocks

A `tool_definition` object places a tool's full definition inside a `tool_addition` block of a `role: "system"` message in the Claude Messages API. The feature is in beta behind `inline-tools-2026-09-15`, for models with mid-conversation system messages such as `claude-haiku-5-5`. Verify each item before shipping.

- [ ] **No computer use or browser use tool is defined in a message.** Both return a 400 error during the beta and must be declared in `tools`, then added by reference. Custom tools and other Anthropic-defined client or server tools can be defined with their usual `tools` configuration, including `defer_loading` and `cache_control`.
- [ ] **At least one entry in `tools` is not deferred.** Deferred means declared with `defer_loading: true`, and a tool search tool counts as non-deferred. An all-deferred array draws a 400 error unless the request has the `inline-tools-2026-09-15` header and a `tool_addition` block in `messages`. Even then, the first by-value definition causes one full prompt cache miss.
- [ ] **Tool-specific beta headers persist.** When a server tool defined by value has a dated type that needs its own header, each subsequent request in the conversation sends it.
- [ ] **`cache_control` appears once per definition.** It belongs on the block or inside the definition, and not in both places. It is counted against the request's breakpoint limit and is absent from any deferred definition.
- [ ] **Byte sizes stay within 4 MB (4,194,304 bytes).** That cap applies to the rendered tool text. It also applies to the combined definitions sent after the first user message that are still available after any message. Going over either returns a 400 error with `error.details.error_code` set to `available_tools_limit_exceeded`.